The `import` line for `BatchCreateParams` determines whether Java code gets the beta or the non-beta class in the Claude Java SDK, because both share that name. `BatchCreateParams` describes a new Message Batch, a group of Messages API requests that Claude processes asynchronously. Pick the package that matches the client path being called:

| Client path | Package for `BatchCreateParams` |
|---|---|
| `client.messages().batches()` | `com.anthropic.models.messages.batches` |
| `client.beta().messages().batches()` | `com.anthropic.models.beta.messages.batches` |

```java
import com.anthropic.models.beta.messages.batches.BatchCreateParams; // pairs with client.beta()
```